Seconds for participants and minutes for the meeting: the Zoom plugin's minutes-calculation guide records this unit difference in Zoom's Reports API. Host minutes are read straight from the `/report/meetings/{id}` response with no conversion. Each attendee's time from `/report/meetings/{id}/participants` is divided by 60 first, then rounded to two decimals as below. Both responses use the same field name for these values, `duration`.

```javascript
durationMinutes: Math.round(duration / 60 * 100) / 100
```